After Claude shows a usage chart, a short message such as "now compare that to last month" or "show me just Claude Code" refines the result in place. This works because analytics chat, available on Claude's Enterprise plan, carries context from one question to the next in the same conversation. Narrowing the period, breaking a figure down by product, and moving to a related metric are all possible without beginning a new conversation.